Even a simple name like `dashboard_mockup_v1.pdf` reaches a Compliance API client as a percent-encoded value after `filename*=utf-8''` in the `Content-Disposition` header. A parser for Claude Enterprise file downloads therefore has to handle that syntax on all files, not just those with non-ASCII names. It should also expect a chunked body each time (`Transfer-Encoding: chunked`) and read `Content-MD5` as an RFC 1864 base64 digest of the served bytes. The name syntax is the RFC 5987 extended form.